**Shuffled positions and no forced winner**

On each case of a two-candidate comparison for a Claude app, the current system's output might land in position A or position B, because the assignment should be randomized anew every time. The judge model then reads both, and it may find that neither output comes out ahead or that neither is good. Forcing a pick in those situations is avoided by giving the judge two more permitted answers, `tie` and `both_bad`.